The cold-start-interview skill in the ai-governance-legal plugin, part of Anthropic's claude-for-legal repository, includes a fallback for users who are slow to name their AI red lines, the use cases that are an automatic no at their company. It lists five common categories for Claude to probe: biometric data, emotion detection, political/religious inference, fully automated adverse decisions affecting employment or credit, and uses involving children.